**Caching the start of a Claude request while leaving the end uncached**

Many requests to the Claude API begin with stable material and finish with something that varies, such as a long text to summarize followed by an instruction about what to focus on. Prompt caching can save the work for the early part alone. Claude stores everything through one marked block, with that block included, and handles the remaining content in the ordinary, uncached way. The marked block that sets this boundary is the cache breakpoint, created with `cache_control` set to `{"type": "ephemeral"}`.